A senior reviewer keeps flagging the same faults: copied code, features built for needs nobody has yet, and the occasional security hole. She would prefer that authors caught these before asking for her time.

Classmethod, a Japanese cloud integrator, took that approach with Claude Code, a command-line AI coding tool. At the time of Anthropic's customer story, it was gradually implementing mandatory AI-powered self-reviews before pull requests in several projects. In those reviews Claude Code detected security risks and violations of the DRY and YAGNI principles, catching redundant code and unnecessary complexity before they reached production.

Classmethod also used two commands that provided instant context and feedback:

```
/explain-pr
/review-pr
```

The mandatory self-review was still being rolled out and covered several projects, so it should not be described as a finished company-wide rule.